Picture a deploy still running in a background thread when the session reports that it's idle. The turn hasn't finished, because the agent's call has no result yet. A Claude Managed Agents (beta) client with async tools tells this case apart by the stop reason on the `session.status_idle` event, read in Python as `event.stop_reason.type`. The value `requires_action` means that a call waits on the client, which keeps reading. The value `end_turn` marks a completed turn.